Async calls receive more than one result, and that count separates them from ordinary calls on the Claude Messages API. An ordinary tool call has a single result, and the conversation halts until it comes. During an async call the conversation proceeds while the tool runs: a supported model such as Claude Fable 5.2 can call the application's other tools, tell the user what's happening and respond to the user's next message. The feature, async tools, is stable and limited to select models.